**Worked example: gathering inputs after a product change**

Suppose a small company has changed a product, notices AI-generated answers that still describe the old version, and has drafted a new product page. Four skills from SEO Toolkit & AI Visibility - Automations.app, a Claude marketplace plugin, fit the situation. The order here is illustrative, while the purposes and inputs are those in the plugin's listing.

1. The team collects actual dated example answers, the current primary facts and proof of the change. These feed `ai-answer-fact-drift-review`, which identifies material outdated statements in observed AI-generated answers about a business.
2. Next it assembles the approved business identity, URLs, policies, product facts and page snapshots. With these, `ai-entity-fact-reconciliation` reconciles verified business facts across the owned pages that AI systems use.
3. The new draft goes to `ai-content-evidence-worthiness` along with primary sources, original data and the audience task. That skill evaluates whether the page adds unique, verifiable information helpful to AI and human search.
4. Finally, the team supplies its published-content policy, robots.txt (the site's file of crawler rules), provider crawler docs and verified public access to `ai-crawler-policy-matrix`, which reviews search, training and user-triggered access preferences as independent choices.

The listing also addresses how such inputs are handled. It describes the plugin as instruction-only, without a built-in network client and without telemetry. It adds that the AI host may process inputs remotely, and that optional authorized tools may send queries, URLs or report parameters to selected providers.